Reading Anthropic's guide gives a Bedrock customer a description that may not be exact for their platform on two points, namely some of the controls and data retention. A customer who needs the specifics should ask AWS. This possible gap applies during the beta period of Enterprise Frontier Safeguards (EFS) on Amazon Bedrock, and it concerns how the Bedrock version compares with what Anthropic's EFS guide describes.